**Structured outputs and strict tool use: availability**

Structured outputs and strict tool use are generally available on every Claude platform: the first-party Claude API, Claude Platform on AWS, Amazon Bedrock, Google Cloud Vertex AI and Microsoft Foundry. The exception depends on the organization and the model family. In a CMEK organization, neither feature is available for Claude Fable or Claude Mythos models.